Ploy is an AI marketing platform that appears as a plugin in the Claude marketplace. Its listing describes the platform as something that turns a website into a growth engine, and it carries the tagline "Make your website self-optimizing. Grow revenue." The growth-engine description is the listing's own claim about the product. The same listing says Ploy is used in Claude to build and improve a site, grow traffic, and turn more visitors into customers.